**What makes agents-md stay out under its default mode**

The agents-md plugin in Claude Code, running in its default `claude-md-or-agents-md` mode, loads `AGENTS.md` only for projects without instruction files of their own. If a `CLAUDE.md`, `.claude/CLAUDE.md` or `CLAUDE.local.md` sits in any directory from the root down to the working directory, the whole project is left to the Claude Code engine and the plugin does nothing. Four things do not count as the project's own: the organization's managed file, the person's `~/.claude/CLAUDE.md`, a `.claude/rules` file, and an added directory's `CLAUDE.md`.